GitHub SEO Skill by Devkind, an Agent Skill for GitHub SEO (search engine optimization), covers five areas according to its listing in the Claude marketplace. The first is a repo audit, that is, a review of a repository. Next come a search-ready README and a pre-publish secret scan, which checks for secrets before publishing. The last two items that the listing names are launch order and MCP registry submissions.